**I want my MCP server to unlock extra tools only for our own app. Can I check the name in `clientInfo`?**

You shouldn't. In the Model Context Protocol (MCP) specification 2026-07-28, the `_meta` fields `io.modelcontextprotocol/clientInfo` (client name and version) and `io.modelcontextprotocol/serverInfo` (server name and version) are self-reported by the sender, and the protocol does not verify them. A client name in that field proves nothing about who sent the request.

Both fields are intended for display, logging and debugging. Implementations SHOULD NOT use them to change the behavior of the client or server, and SHOULD NOT rely on them for security decisions. For access control over HTTP, MCP provides an Authorization framework that HTTP-based implementations SHOULD conform to, while STDIO implementations retrieve credentials from the environment.